When a TinyFish setup is not working, the trouble may lie in MCP (Model Context Protocol) registration, in authentication or in connectivity. The TinyFish plugin in the Claude marketplace has a component for diagnosing and repairing those three areas, and it relies on the TinyFish CLI's own doctor to carry out the config checks. Like the CLI tool it runs, this plugin component is named doctor.